Anthropic's legal-clinic plugin has two unlawful detainer (UD) rows in its California plausibility bands, which are rough ranges for checking student-entered due dates. The UD response, post-AB 2347, is put at about 10-14 calendar days after service. It is computed in court days per CCP § 1167 and § 12a, and must be confirmed against the current rule. The post-judgment motion to stay is put at about 5 calendar days, citing CCP § 918 and local rules, with a note of emergency timelines.